**All our access runs through a cloud provider account, and nobody here has signed up for the Claude API directly. Does that rule out Claude Managed Agents?**

It doesn't. Either of two kinds of credentials gets you started with the Claude Managed Agents beta: credentials for the Claude API, or credentials for a cloud platform that offers Managed Agents. Those platforms are Amazon Bedrock, Claude Platform on AWS, and Claude Models on Google Cloud (Anthropic managed), where some features and session behavior differ from the Claude API.

Credentials alone are not the full list. Every request to a Managed Agents endpoint also needs a beta header, which the SDK and the `ant` CLI set for you. For cloud or self-hosted sandboxes, your organization must also not have HIPAA readiness enabled.